**Would Claude really use support guidelines stored in memory?**

*I run a small help desk and can't picture how saved files end up shaping a reply. Got a concrete case for the Claude memory tool?*

Anthropic's own example is a help desk case. A user writes, "Help me respond to this customer service ticket." Claude begins by listing `/memories`, and the application's reply shows two files: `customer_service_guidelines.xml` and `refund_policies.xml`.

Claude then views `customer_service_guidelines.xml`. The application returns its text, which includes rules such as addressing customers by their first name and using empathetic language. With those stored guidelines in hand, Claude says it can help craft a response based on them and asks for the ticket details. The tool is available on all Claude 4 and later models, and your application performs both lookups.